Test plans are handled by a pair of tools, `create_test_plan` and `get_test_plan`. Test cases have a longer list, with `draft_test_cases` and `get_test_case_drafts` for drafts, plus `create_test_cases`, `list_test_cases`, `get_test_case` and `archive_test_case`. All of them appear in the Claude marketplace listing for Qlane, the connector that runs an app and tests it in a real browser.